Working out who settled a Claude Enterprise member's request for a higher spend limit depends on where the action happened. A decision made through the Claude Enterprise Admin API (public beta, Enterprise plans with usage credits enabled) is attributed to a `scoped_api_key_actor`. An admin acting in claude.ai appears as a `user_actor`, even if the request closed automatically because that admin raised a seat-tier limit, raised the member's limit, or enabled usage credit billing. The attribution is `null` for pending requests, deleted admin accounts and resolutions by Anthropic support. The field holding it is `resolved_by`.